The delegated message is the text a coordinator sends to a subagent when handing off work in a Claude Managed Agents (beta) multiagent session. It is one of two channels for getting information to the subagent, which cannot read the coordinator's conversation history. Anything the subagent needs to act on is either stated in that message or written to disk, where the subagent can reach it because all threads in the session share the filesystem.